**Two thinking blocks, only one of them cached so far**

During a weather lookup on the Claude API, Claude produces one thinking block before calling a tool and another after seeing the result. The application's second request returns `thinking_block_1`, the `tool_use` block and `tool_result_1`, with the cache breakpoint on that result, so those items and the original user message are cached. The newer reasoning and the text answer are output of that same call and are not written by it. The rule behind the difference is that prompt caching saves request content, not the response.